**Q: I'm short on time today. Am I right that I can pick a brief version of the ip-legal setup now and do the longer one later?**

You are. The cold-start-interview skill of the claude-for-legal ip-legal plugin tells Claude to open with a "fork-first" preamble, meaning the choice of path comes at the start. The preamble is kept to 3-4 short lines, and Claude is to ask quick-or-full before anything else. The quick setup is presented as taking 2 minutes and the full setup as taking 15 minutes. According to the preamble, you can upgrade at any time with this command:

```
/cold-start-interview --full
```